**Q: My worry with letting Claude Tag diagnose incidents is that it'll roll back production the moment it thinks it has found the cause. Does it?**

Not in the on-call workflow. Claude Tag proposes the fix in the alert's thread and runs a rollback only after the on-call engineer approves it there. Your standing instruction for the channel should say that Claude waits for a person's approval before a rollback. Once approval arrives, Claude runs the runbook's rollback step through the channel's deploy connection and confirms the recovery. Whether it can execute that step at all depends on the access and permissions your admin gave it in the channel; those decide whether Claude runs the step or writes it out for a person to run.